**The Telemetry row in Claude Code's `/status`**

**Telemetry** is the `/status` row in Claude Code that reports on an organization's OpenTelemetry export. It's worth checking if an administrator filled in **OTLP endpoint** in the Enterprise Admin Console. For a developer who is signed in to the organization, the row shows the host of the organization's collector, marked `(set by your organization)`. It also shows the content that Claude Code sends to that collector.